**Need a quick triage list for auditing an eval that compares Claude models or prompts. What goes first in the write-up?**

Open with defects likely to make the numbers actively misleading. There are seven:

1. A non-deterministic judge.
2. A noise floor larger than the effect sought. The noise floor is the half-width of the paired-difference 95% confidence interval on the target metric.
3. A train/test split selected by score.
4. Gold (reference) answers derived from a model under comparison.
5. Reachable ground truth.
6. "No answer" conflated with "negative".
7. Infrastructure errors scored as failures.

After these come the issues that add noise or limit generality without flipping a conclusion.